Yesterday Oksana uploaded a new build of her clinic network's scheduling-helper plugin to their Claude Team organization, and this morning staff report worse results. She wants everyone back on last month's build without hunting for the old zip file.

Rolling back in Claude's **Organization settings** does this for a plugin or skill the organization uploaded, on Team or Enterprise plans:

1. On the **Inventory** tab of **Plugins & skills**, or the **Plugins** page, open the menu at the end of the item's row and select **Version history**.
2. Open the menu of the earlier version.
3. Select **Revert to this version** and confirm.

Members then get that version, and the **Current** marker, which shows what members receive, moves to it. This works because Oksana uploaded the plugin. Reverting isn't available for an item synced from a repository.